Of the diagnoses Claude posted this week, how many did a human act on with no evidence link clicked, no pushback, and no independent check noted in-thread? Anthropic's On-Call Kit asks teams to track that proportion of unverified acceptances and to trend it next to false pages in each weekly handoff. Its replay evaluation document, `eval/replay.md`, calls the number the "rubber-stamp fraction".